**Once the tunnel stack is running in Kubernetes, Claude picks up my MCP servers on its own, doesn't it?**

No, a running stack is the middle of three stages. A Claude Enterprise MCP tunnel is set up by creating the tunnel in claude.ai, deploying the tunnel stack, and then adding your MCP servers as connectors. The last stage is still ahead of you.

Check that each server qualifies before you add it. It has to use the Streamable HTTP transport, it has to require OAuth, and it has to fit the limits for MCP servers. A server on another transport, or one that accepts callers without OAuth, needs to be changed first.